A nonprofit's developer is building a tool that pulls deadlines and award amounts out of long grant announcements. Money is tight, and she worries that picking the least expensive Claude model means accepting less room for documents.

Among these four models, price varies widely while the size limits do not. Prices are base rates per million tokens (MTok).

| Model | Input / output per MTok | Context window | Max output |
| :-- | :-- | :-- | :-- |
| Claude Fable 5.2 | $8 / $40 | 1M | 128K |
| Claude Opus 5.6 | $4 / $20 | 1M | 128K |
| Claude Sonnet 5.6 | $2 / $10 | 1M | 128K |
| Claude Haiku 5.5 | From $0.10 / $0.50 | 1M | 128K |

Claude Haiku 5.5 is the cheapest, and extraction is one of the tasks it is built for. "From" matters: its lowest rates cover prompts up to 100,000 tokens, and longer prompts cost $0.50 / $2.50, still below the other three. Max output here is the synchronous Messages API limit.